**Q: I belong to a few Sentry organizations with lots of projects. When Claude helps me set up the Sentry triage Managed Agents quickstart, how does it decide which one to point the agent at?**

You make that choice. The `CLAUDE.md` of the Sentry triage quickstart in anthropics/claude-quickstarts tells Claude to use the installed Sentry plugin to list the organizations and projects you can access and then ask you to pick the target. Its wording is "Never guess." If the plugin's `sentry` MCP server is not authenticated, Claude is to ask you to run `/mcp` and sign in. The organization and project slugs then go to the setup script:

```
./agents/setup.sh --org <slug> --project <slug>
```